**Questions and answers: reading events and MCP elicitation on Amazon Bedrock**

These answers concern the beta Managed Agents API on Amazon Bedrock.

**Which type covers every kind of event in a session?**
`BetaManagedAgentsBedrockSessionEvent` does. It is the union type for all event types in a session, meaning that a value of this type can be any one of those events.

**How is one kind of event told from another?**
A session event has a `type`, described by `BetaManagedAgentsBedrockSessionEventType`. Among its values are `user.message`, `user.interrupt` and `user.tool_confirmation`.

**Under which type does the result of a built-in tool call appear?**
Two are possible: `user.tool_result` and `agent.tool_result`. A client should handle both, whether it lists the session's events or streams them.

**What is an MCP elicitation request?**
It is a request from an MCP server to the person who created the session. Its type is `BetaManagedAgentsBedrockMCPElicitationRequest`.

**How many forms can that request take?**
There is one variant, `BetaManagedAgentsBedrockMCPElicitationURLRequest`.

**What answers can be given to the MCP server?**
An answer to an MCP server's request has the type `BetaManagedAgentsBedrockMCPElicitationResponse`, which has three variants. `BetaManagedAgentsBedrockMCPElicitationAccept` accepts, `BetaManagedAgentsBedrockMCPElicitationDecline` declines, and `BetaManagedAgentsBedrockMCPElicitationCancel` cancels. Decline and cancel are separate variants with separate type names.